The author of a car-rental company's runbook wants one copy-paste health check for Claude Opus 5.6 on Amazon Bedrock, and is unsure which details belong in the address and which in the payload.

On `bedrock-runtime`, the URL path carries the model, here the inference profile ID `global.anthropic.claude-opus-5-6`, followed by `/invoke`. The JSON body carries the API version as `anthropic_version`, beside `max_tokens` and `messages`. A `content-type: application/json` header goes with it.

```bash
eval "$(aws configure export-credentials --format env)"

curl https://bedrock-runtime.us-west-2.amazonaws.com/model/global.anthropic.claude-opus-5-6/invoke \
  --aws-sigv4 "aws:amz:us-west-2:bedrock" \
  -u "$AWS_ACCESS_KEY_ID:$AWS_SECRET_ACCESS_KEY" \
  -H "x-amz-security-token: $AWS_SESSION_TOKEN" \
  -H "content-type: application/json" \
  -d '{
    "anthropic_version": "bedrock-2023-05-31",
    "max_tokens": 1024,
    "messages": [{"role": "user", "content": "Hello, world"}]
  }'
```

As a Covered Model, Claude Opus 5.6 requires 30-day data retention unless the account qualifies for zero data retention. Bedrock rejects the request if retention is off and the account isn't confirmed.